**I'm fairly new to commercial real estate deals. Can CREparser Deal Review help me with an appraisal, or with seeing whether the signed lease matches what was agreed earlier?**

Both tasks appear in its Claude marketplace listing. For an appraisal, CREparser Deal Review produces an abstract, a summary of the key contents, and tests the valuation arithmetic inside it. For the second task, it compares a letter of intent or a term sheet with the signed lease, which puts the earlier document and the final one side by side for review. As with its other reviews, the listing says each figure links to the passage or cells it came from.